A high-risk rating from `use-case-triage` cannot turn into a low-risk conclusion in a later Privacy Impact Assessment unless the assessment explains the reason and identifies what changed. In Anthropic's claude-for-legal privacy-legal plugin this comes from the cross-skill severity floor rule, under which severity found upstream is carried forward as a minimum. The plugin's `pia-generation` skill applies the rule when it builds on prior outputs.